**Who decides how a file is encoded?**

Two engineers at a solar-panel installer are scripting requests to Claude with Anthropic's `ant` CLI. Some requests carry PDF spec sheets and others carry plain-text notes. One engineer asks whether the script has to branch on file type and convert the PDFs itself.

It doesn't. An `@file` reference is a string beginning with `@` in a stdin body or a structured flag value, and `ant` swaps it for the named file's contents. Binary files are base64-encoded automatically, so this source object inside a document block is enough:

```
source: {type: base64, media_type: application/pdf, data: "@./panel-spec.pdf"}
```

When the script should fix the encoding explicitly, two forms override the automatic choice: `@file://` forces the contents in as text, and `@data://` forces base64. A step that must always fill a base64 field can use `@data://`.